**`workflows.max_live_threads` and `workflows.max_live_threads_per_run` look nearly identical in self-hosted Claude Managed Agents. Why are there two?**

Both limit simultaneous workflow agents, but over different scopes. `workflows.max_live_threads_per_run` (`CMA_WORKFLOWS__MAX_LIVE_THREADS_PER_RUN`) applies to a single dynamic workflow run. It defaults to `64`, and agents beyond that number wait. `workflows.max_live_threads` (`CMA_WORKFLOWS__MAX_LIVE_THREADS`) applies to all of one session's runs taken together and defaults to `128`.

The two accept the same range. The minimum is `1`, and the maximum is `2000` when `store.backend` is `postgres` or `128` when it's `memory`. On the memory store, the session-wide default is therefore already at its ceiling.

These workflow agents don't count toward `limits.max_live_subagent_threads`, the separate cap on a session's subagent threads.